A stock-photo marketplace generates short keyword lists for uploads. Its Claude Opus 5 requests tell the model to skip reasoning, cap the reply tightly, and read `content[0].text`. Pointed at Claude Fable 5.2, every request fails.

The culprit is `thinking: {type: "disabled"}`. Claude Opus 4.8 accepts it, and Claude Opus 5 accepts it at effort `high` or lower. Claude Fable 5.2 always runs adaptive thinking, where the model determines when and how much to think, and it returns a 400 error for that setting at any effort level.

Three changes follow once the field is deleted:

- **Spend:** choose a lower effort level, which is the way to hold down token use on Claude Fable 5.2.
- **Cap:** revisit `max_tokens`, since it covers thinking plus response text.
- **Parsing:** select content blocks by `type`, because `thinking` blocks come first.